**Q: I own our Azure subscription, so I assume I have all the rights to federate Entra ID with the Claude API?**

Subscription rights cover only one part. Workload Identity Federation (WIF) with Microsoft Entra ID needs all of the following:

- **Azure subscription:** You need permission to assign managed identities, or to configure Entra Workload Identity on Azure Kubernetes Service (AKS).
- **Entra tenant:** You need permission to create one app registration and service principal, which serve as the shared Claude API audience.
- **Tenant ID:** Look it up in the Azure portal under **Microsoft Entra ID → Overview → Tenant ID**.
- **Claude Console:** You need permission to create service accounts, federation issuers and federation rules for your Anthropic organization.

You should also be familiar with those three WIF concepts before you start.